**What should I send support about a fallback problem?**

*I've been staring at a Claude API response that stayed a refusal even with the server-side fallback beta turned on, and I'm ready to open a ticket. What details do they want from me?*

Include two things: the request ID and the `stop_details` from the response. That applies to any problem with server-side fallback, the feature that retries a refused request on another model through the `fallbacks` parameter.

Before filing, read `stop_details` and `usage.iterations` yourself, since they may reveal the cause. A `fallback_message` entry means a fallback model ran and also declined, so rephrase the request. If `recommended_model` names a model, that model was rate limited or overloaded.